**Briefing: the Amodei conversation at Code w/ Claude 2026 San Francisco**

Code w/ Claude 2026 San Francisco included a session titled "A conversation with Dario Amodei & Daniela Amodei." Its format was a moderated conversation. Dario Amodei and Daniela Amodei were the two people named in the title, and Ami Vora was the moderator.

The session was recorded, and the recording can be replayed on claude.com. The site describes its recordings from the event as "Keynotes, demos, and conversations with the teams behind Claude," and says they were "Recorded at Code w/ Claude 2026 San Francisco and ready to replay."

Key details:

- **Event:** Code w/ Claude 2026 San Francisco
- **Session title:** "A conversation with Dario Amodei & Daniela Amodei"
- **In conversation:** Dario Amodei and Daniela Amodei
- **Moderator:** Ami Vora
- **Availability:** a recording for replay on claude.com
- **Session page:** https://claude.com/code-with-claude/session/a-conversation-with-dario-amodei-daniela-amodei

Three people are attached to the session, but only two appear in its title. Ami Vora is credited in the description, which reads "A conversation with Dario Amodei & Daniela Amodei moderated by Ami Vora."